# Troubleshooting the Code tab in Claude Desktop after Claude Code 2.1.332

The Code tab is where Claude Code runs inside the desktop app. These cases trace back to version 2.1.332, released November 25, 2026.

### My subagent or default model setting has no effect

*Check:* the tab is on Anthropic's API, your own settings include a gateway address, and the model id beside it does not begin with `claude`.
*Cause:* the release made the Code tab ignore default, side-request, alias and subagent model ids of that kind under those conditions.

### `CLAUDE_CODE_AUTO_COMPACT_WINDOW` seems to be skipped

*Check:* the value is under 200K and sits in your own settings beside a gateway address, with the tab on Anthropic's API.
*Cause:* values below 200K were made to be ignored there.
*Fix:* use `/autocompact`.

### Plan mode asks me to approve a command it used to refuse

*Check:* you entered the plan from Manual or Accept edits.
*Cause:* when no auto mode safety check can judge a command, plan mode was changed to request approval rather than refuse. VS Code got the same change.

### A warning says part of my session couldn't be saved

*Cause:* this warning was added to the Code tab and VS Code in 2.1.332.
*Fix:* follow its instructions to save the session with `/compact`.

### A notice says earlier messages weren't loaded

*Cause:* it appears when a resumed session's earlier messages weren't loaded. The terminal already had this notice, and the release added it to the Code tab and VS Code.